# How to test a Google Cloud identity connection in Claude Tag

A Google Cloud identity connection lets Claude Tag exchange a short-lived identity token at your workload identity pool and call Google Cloud APIs with the result. After connecting one, test it as follows.

1. **Pick the right place.** Federated connections work only in agent sessions, such as a Slack channel. A personal session, such as a direct message with `@Claude`, can't run this test. Choose a channel where the connection applies and start a new thread.
2. **Meet the prerequisites.** The check reads a bucket's metadata. The identity therefore needs the `storage.buckets.get` permission on that bucket, and `storage.googleapis.com` has to be listed under the connection's **Allowed hosts**.
3. **Turn on logs first if you want evidence.** Google leaves Data Access audit logs off by default. Enable them before the test for the Security Token Service API and Cloud Storage, and also for the IAM Service Account Credentials API if the connection acts as a service account.
4. **Send the prompt.** Replace `example-reports` with a bucket that the identity can read.

```text
@Claude Connectivity check for this channel's Google Cloud connection. Please run exactly:

curl -sS -o /tmp/resp.txt -w '%{http_code}' https://storage.googleapis.com/storage/v1/b/example-reports

and tell me the HTTP status code it prints, then paste the contents of /tmp/resp.txt.
```

5. **Read the result.** Look for status 200 together with a JSON body whose `kind` field is `storage#bucket`. That combination confirms two steps: the token exchange succeeded, and so did the Cloud Storage API call.